A long-running research agent sometimes receives a response saying that Claude wants a function run, but the agent's code finds no call in that response. The code inspects only the newest response, and the team recently turned on a beta that lets a turn carry on across requests.

That beta is Resumable Messages in the Claude Messages API, under which one turn can span several requests. When a request enables it, the tool calls behind `stop_reason: "tool_use"` can be in earlier responses of the same turn rather than in the latest one. A loop that looks for `tool_use` blocks only in the final response's `content` can therefore miss calls. The agent needs to account for the turn's earlier responses too. For requests with Resumable Messages enabled, that feature's own steps for client tools (tools that your code runs) replace the standard `tool_use` handling.